**Troubleshooting: telemetry and helper programs after developers sign in to the Enterprise Admin Console**

These entries cover Claude Code on computers that have their own managed settings while the developer is signed in to an organization managed in the console.

**The computer's OpenTelemetry collector stopped receiving data.**
An admin filled in **OTLP endpoint** in the console. Claude Code then sends OpenTelemetry data only to that collector. The console's OTLP fields override the computer's address, protocol, resource attributes, and content settings.

**`CLAUDE_CODE_ENABLE_TELEMETRY` is `0`, yet export continues.**
That value on the computer doesn't stop exports to the console's collector. Turn the export off in the console's JSON. One local variable behaves differently: `OTEL_LOG_ASSISTANT_RESPONSES` set to `0` on the computer is still honored, within certain limits.

**The certificate variables for the collector have no effect.**
Exports to the console's collector ignore `OTEL_EXPORTER_OTLP_CERTIFICATE`, `OTEL_EXPORTER_OTLP_CLIENT_CERTIFICATE`, and `OTEL_EXPORTER_OTLP_CLIENT_KEY`. Using gRPC doesn't change that. Use these variables instead:

| Need | Variable |
| - | - |
| Private CA | `NODE_EXTRA_CA_CERTS` |
| Client certificate | `CLAUDE_CODE_CLIENT_CERT` and `CLAUDE_CODE_CLIENT_KEY` |

**A hook, MCP server, or credential helper no longer has the gateway's address.**
From Claude Code 2.1.336, these programs don't receive the console's gateway address, nor a base URL that differs from the cloud provider's own service address. They receive whatever address the managed settings or the developer supplied, which may be nothing. Earlier versions pass the gateway's address along. Put the address in the managed `env`, for example as `ANTHROPIC_BASE_URL` for a gateway.